Before a standup, a product manager for a language-learning app wants a fast read on how this week's signups compare with last month's. The answer shows a dip, and now his team wants a thorough investigation into what caused it.

A Claude Data dashboard is the right tool for the first question. Dashboards are made for quick, exploratory questions like that comparison: he asks in plain language, and Claude writes the queries and builds the charts. The second question goes beyond what dashboards are made for. When a question needs deeper analysis, he should send the dashboard to another tool and continue the work there. Claude Data is available on Pro, Max, Ultra, Team, and Enterprise plans.